A test engineer is porting a desktop automation script to the web. Her old script asked where the mouse pointer was sitting before each step, and she wants the same query in the Browser Automation Demo, the `browser-use-demo` project in Anthropic's claude-quickstarts repository on GitHub.

She will not find it there. The desktop-level computer use action `cursor_position`, which returns the current (x, y) pixel coordinate of the cursor, is not included in this demo. Computer use gives general desktop control for any application, while the browser demo focuses only on browser-based tasks.

The README's reason is that the `ref` parameter, an identifier for a page element, gives reliable element-based targeting and replaces cursor tracking. She can call `read_page` to get the DOM tree with element refs, then pass a `ref` to an action such as `left_click`.